Claude Code contribution metrics, launched by Anthropic in public beta on January 29, 2026, integrate with GitHub to surface three data points. Pull requests merged tracks PRs created with and without Claude Code assistance. Code committed shows lines of code committed to a team's repositories with and without Claude Code assistance. Per-user contribution data helps identify adoption patterns across the team.